**I thought a refresh token lasts until somebody revokes it. Can I treat linking as one-time setup?**

No. In Linked billing (Claude Platform OAuth, beta), a refresh token expires after 1 year. As that date approaches, link the customer again: unlink them, then have them approve once more.

The same unlink-and-approve sequence applies when:

- the refresh token was lost or leaked
- you lost the response from the code exchange
- you changed your operator service account and you use this customer's OAuth tokens

Each relink has a cost, because billing through the connection stops from the unlink until the new code exchange succeeds. Agree on a time beforehand with someone who has the Admin or Billing role in the customer's organization.